**Fastest way to check whether my Zoom Windows SDK app is missing its message loop?**

Put a log line inside the authentication callback and see whether it ever appears. The Zoom plugin's Windows message loop guide, in Anthropic's knowledge-work-plugins repository, suggests this quick test:

```cpp
void onAuthenticationReturn(AuthResult ret) {
    std::cout << "CALLBACK FIRED!" << std::endl;  // Does this ever print?
}
```

Run the app through authentication. According to the guide, if "CALLBACK FIRED!" never prints, the app is not processing Windows messages. The SDK dispatches callbacks such as `onAuthenticationReturn` through the Windows message pump, so without that processing they stay queued.